Outcomes are the building block of Claude Managed Agents that define and check what done looks like. They consist of rubrics, which state the success criteria, and graders, which evaluate output against them. An example rubric for a website optimization task has three criteria: a Lighthouse score above 90, no render-blocking resources, and all images lazy loaded.